During early testing, the developer of a library catalog chatbot named a tool server `localhost:8080`, and the label was never changed. Claude Opus 5.5 accepted it. Claude Opus 5.6 answers the same request with a 400 error.

The chatbot reaches the server through the MCP connector, which connects a Claude request to MCP servers, each with a name. Claude Opus 5.6 returns a 400 error for some server names that Claude Opus 5.5 accepts, and `localhost:8080` fails because it contains a colon. Renaming the server to something like `library_catalog` or `catalog-2` solves it, since short names made of ASCII letters, digits, hyphens, and underscores need no change.

For any other name, such as a long one or one with other characters, the developer should test it on Claude Opus 5.6 and rename the server if the API rejects it.